**Q: I wrote a helper for Claude Tag's Slack channels in the Anthropic TypeScript SDK and planned to reuse it for Slack workspaces, since I expected the same five methods. Will that work?**

Only in part. Unlike `slackChannels`, the beta resource `client.beta.organization.claudeTag.slackWorkspaces` has no `create` and no `delete`. It has three methods:

- `retrieve(id, { ...params })` sends GET /v1/organizations/claude_tag/slack_workspaces/{id}.
- `update(id, { ...params })` sends POST /v1/organizations/claude_tag/slack_workspaces/{id}.
- `list({ ...params })` sends GET /v1/organizations/claude_tag/slack_workspaces.

`retrieve` and `update` return `BetaClaudeTagSlackWorkspace`, and `list` returns `BetaClaudeTagSlackWorkspacesPageCursor`. Your helper's read, update and list logic has a counterpart for workspaces, while its create and delete logic applies only to channels.